**Forty turns into a code review and I forgot our typing policy**

*My review bot runs on Claude Opus 5.6 through the Messages API. Only now did I remember that suggestions must be fully typed. Do I have to rewrite the system prompt and lose my cache?*

No rewrite is needed. Leave the top-level `system` field alone and append a mid-conversation system message, an entry in `messages` with the `system` role, directly after the latest `user` turn:

```json
{
  "role": "system",
  "content": "From now on, every suggestion must include explicit type annotations."
}
```

All earlier turns remain byte-identical, so the prefix that the previous request cached is still read from cache. That benefit requires prompt caching to be enabled with a `cache_control` field, and the conversation must meet the minimum cacheable prompt length.